**Documenting each walkthrough as process owners drop it in**

When process owners drop walkthrough notes into a parent Controls folder, Claude Cowork can check it on weekdays at 9am and write a narrative, risk and control matrix and flowchart to a subfolder named for each process. Instructions to skip any walkthrough older than its package and never overwrite an existing file belong in the request. Claude needs access to Controls, and a local folder requires an awake computer running the Claude desktop app. The setup is a scheduled task that runs a custom skill such as `/controls-package`.